A team with its own component library wants mockups made from those components. Claude Design supports this: given an imported design system, Claude uses the actual components, compares what it produced with the system and fixes problems before showing the result. More than one system can be imported, and the accepted origins are a local codebase, a GitHub repo, design files and raw uploads. The Claude Code command that pulls a design system in is this one:

```
/design-sync
```